Sessions in a text-adventure game run for many turns, and the developer tracks input tokens per turn. Having moved the narrator from Claude Haiku 4.5 to Claude Haiku 5.5, she sees long sessions consume more input than the visible dialogue seems to explain, even after allowing for the new tokenizer's higher counts.

The extra input can come from thinking blocks, the content blocks that represent the model's reasoning. Claude Haiku 4.5 keeps only the latest turn's thinking blocks in context. Claude Haiku 5.5 keeps the blocks from earlier turns too, and that earlier thinking adds input tokens. This applies even if her Messages API requests never set `thinking`, because adaptive thinking is on by default for Claude Haiku 5.5.

The feature to use is thinking block clearing, which removes older thinking blocks. It addresses the difference directly when she wants earlier reasoning out of a long game's context.